Claude Code is Anthropic's coding tool built to work alongside a developer through every phase of a software project. Its role goes beyond producing code: it is meant to act like another engineer on the team, able to handle work from the initial setup of a project through deployment and support. The intended relationship is a collaborative partnership, and treating Claude Code only as a code generator uses a narrower part of what it was designed to do.